A graduate student named Tomás sometimes needs a single answer from a research agent and sometimes wants a conversation he can pick up again the next day. He wonders whether he needs two separate setups. The Tier 1 Local Docker setup for the Claude Agent SDK research agent, in Anthropic's claude-cookbooks repository, offers both from one shared image.

The first path is ephemeral mode, which has no server: the container handles one prompt in one process and exits. It is launched with `docker run --rm`. The second path is hybrid mode, which runs a FastAPI server and keeps sessions on disk by mounting `./sessions` at `/data`. It is launched with `docker compose up --build`. Tomás uses ephemeral mode for standalone questions and hybrid mode when follow-ups must remember earlier turns.